**Web fetch, web search, a full browser: three ways for Claude to reach the web. What's the rule of thumb?**

Two conditions point to the browser use tool (`browser_toolset_20260801`): the task means acting on webpages, or the pages build their content with JavaScript. Either one is a reason to choose it, and your application then has to run the browser.

When neither applies, go lighter. The web fetch tool and web search tool cover reading pages you can point Claude to and finding sources on the web. Both are server tools, which means the Claude API runs them for you and you have no browser to operate. Summarizing a known article or locating references fits that pair, while clicking through a JavaScript-rendered dashboard fits browser use.